How many tokens were used, and what did they cost? A session transcript from Anthropic's Compliance API can't answer, whether it comes from a Claude Code session on a user's machine or a Cowork session in the cloud. Latency is missing from transcripts too. A dashboard that needs token usage and cost should read those two measures from the Claude Enterprise Analytics API.